A shared helper that blanks instructions by sending a single space would behave inconsistently in the Claude Tag API (beta, for Claude Enterprise organizations only). Against a Slack channel or workspace, text with no visible character clears the instructions. Against a Bundle, replacing the instructions with that text is refused with `400`. The two kinds of instructions accept different values, so the Bundle case needs an empty string in the `instructions` field of Update Bundle.